A developer notices that a multi-agent run in his TypeScript Agent SDK app keeps a different label from the one passed in the tool call's `title` field. He also wants the progress view split into stages.

Both answers lie in the script. The `Workflow` tool (Agent SDK v0.3.149 and later) runs a script that orchestrates many subagents, and its `script` field holds that script inline. It must begin with `export const meta = { name, description }` written as a literal:

```typescript
export const meta = { name: "dependency-audit", description: "Check each package" }
```

The body follows, using `agent()`, `parallel()`, `pipeline()` and `phase()`. Adding the optional `phases` array to `meta` groups agents under named stages in the progress view.

The tool's own `title` and `description` input fields are ignored, because the `meta` block sets both. To change the label, he edits `meta`.